# When deleting Claude's earlier thinking is the correct step

Most work on preserved thinking aims to keep `thinking` blocks valid by leaving the earlier conversation untouched, which is what the API's prefix check verifies. In three situations the harness gives up the blocks deliberately.

**Content that must go.** Keeping thinking is never a reason to go on sending a secret, injected text or personal data that has to be deleted. If it sits in `system` or `tools`, it is removed there in running conversations too, and all thinking blocks in those conversations are deleted.

**A file moved out of the start.** A running conversation's opening message normally stays as last sent, like its `system` and `tools`. Moving a file out of the opening message or out of `system` is the exception. That edit invalidates all earlier thinking; on 2026-12-16 it was observed to return a 400 on the Claude API in `"error"` mode. The move is paired with deleting every earlier `thinking` and `redacted_thinking` block, once, between tool rounds, as a recorded strip.

**Several models without adaptive thinking.** Where each model in a conversation has its own `system` or `tools`, one model can fail the prefix check on another's blocks. The usual answer is `prefix_mismatch_behavior` set to `"drop_block"`, but that needs `adaptive` thinking. Without it, the harness moves to one shared `system` and `tools` and deletes all earlier thinking once.

A deletion has to persist. This matters most for a strip made in response to a 400: unless it is deterministic and recorded, the next turn carries the refused blocks again, and the failure recurs on each turn until the conversation is over.